To confirm that all tracked changes were applied correctly to a reviewed Word file, Claude greps a markdown copy named `verification.md`, expecting the original phrase to be absent and the replacement phrase to be present, and then looks for unintended changes. That copy is made from the packed document:

```bash
pandoc --track-changes=all reviewed-document.docx -o verification.md
```

The same conversion, `pandoc --track-changes=all path-to-file.docx -o current.md`, produces the markdown version used at the outset with tracked changes kept. Both uses of pandoc are part of the redlining workflow in the docx skill, an example in Anthropic's November 19, 2025 article on how to create Skills.